`in_array(AllowedCaller::DIRECT, $tool->allowedCallers, true)` evaluates to false in v1 of the Claude API PHP SDK, the release for API version `2026-10-21`, even when `$tool` was built with that very enum case. The property now holds the case's value, so a search for the case itself finds no match. Nothing throws to point out the mismatch. Adding `->value` to the case makes the search succeed.

```php
$tool = CodeExecutionTool20250825::with(allowedCallers: [AllowedCaller::DIRECT]);

in_array(AllowedCaller::DIRECT, $tool->allowedCallers, true);        // false in v1
in_array(AllowedCaller::DIRECT->value, $tool->allowedCallers, true); // works in v1
```